Nadia, Primary Owner of a nonprofit's Claude Team organization, enabled a project-tracking app for everyone on Monday. By Tuesday, staff were messaging her that Claude still asks them to log in to it, and she suspects she missed a step.

That prompt is expected. On Team and Enterprise plans, access permissions for connectors (Claude's links to outside services) are enforced at the user level. An Owner or Primary Owner enabling a connector makes it available, but each user needs to authenticate with the third-party service when first using it. The exception is a connector that uses a shared credential. Nadia can tell staff to follow the authentication prompts with their own accounts for the service, after which they can use it in Claude.